After a morning spent in a staging workspace, a developer wants the Anthropic CLI (`ant`) to default to the saved login for production instead. Saved logins for the Claude API are called profiles, and two subcommands cover this move. To check which profiles exist, the developer runs `ant profile list`. To make the production one the default, the developer passes its name to `ant profile activate`:

```sh
ant profile activate production
```